An array of `key` and `value` items stands in for a map in Claude structured outputs. Object schemas must list all their keys, since `additionalProperties` has to be `false`, so an object cannot hold names that are unknown when the schema is written. In the array form, each name becomes data in the `key` field and its content goes in the `value` field. Every item is still a closed object with two required string properties.

```json
{
  "type": "array",
  "items": {
    "type": "object",
    "properties": {
      "key": { "type": "string" },
      "value": { "type": "string" }
    },
    "required": ["key", "value"],
    "additionalProperties": false
  }
}
```